**The Windows message loop in Zoom Video SDK apps**

The Windows message loop is the one start-up step that the Zoom plugin for Claude's Video SDK Windows samples guide marks as CRITICAL. For as long as the app is running, the loop removes each waiting message with `PeekMessage`, passes it through `TranslateMessage` and `DispatchMessage`, and once no messages remain, pauses with `Sleep(10)` before checking again.

```cpp
while (running) {
    MSG msg;
    while (PeekMessage(&msg, NULL, 0, 0, PM_REMOVE)) {
        TranslateMessage(&msg);
        DispatchMessage(&msg);
    }
    Sleep(10);
}
```